The `thinking` object in a Claude API request holds only `type` when that type is `"disabled"` or `"between_tools"`, the two values that turn thinking off. Each of these is a complete object:

```json
{"type": "disabled"}
```

```json
{"type": "between_tools"}
```

The fields `display`, `budget_tokens` and `block_binding` are not allowed alongside either type. Only Claude Sonnet 5.5 accepts `"between_tools"`, while Claude Opus 5 and Claude Haiku 5.5 take `"disabled"`.